**How to Match a Write Operation to a Zoom Classic Scope**

These steps use the classic-scopes reference in the Zoom plugin of anthropics/knowledge-work-plugins, which groups Zoom's classic OAuth scopes (named permissions) by category and lists the APIs associated with each.

1. **Name the change as an API.** Write down each operation the app performs, such as Send out an email or Update an app by manifest.

2. **Find the category.** Email operations are under Mail and app operations are under Marketplace. Information Barrier policies have no category of their own and appear under Meeting.

3. **For email, expect one list under two scopes.** `mail:write` and `mail:write:admin` share their APIs. The list includes creating, sending, updating and deleting emails; creating, updating, sending and deleting drafts; updating and deleting threads; batch modifying and batch deleting emails; and moving emails or threads into and out of the TRASH folder.

4. **For marketplace apps, compare the two lists.** `marketplace_app:write` ("Edit marketplace app") stops at creating apps, deleting an app and updating an app by manifest. `marketplace_app:write:admin` ("View and Manage marketplace app information for the account") has those three and five more: enabling or disabling user app subscription, updating the app pre-approval setting, adding app allow requests for users, updating an app's request status, and generating a Zoom App Deeplink.

5. **For Information Barrier policies, separate writing from reading.** Creating, updating and removing a policy belong to `information_barriers:write:admin` and `information_barriers:write:master`. Listing policies and getting one by ID are associated with `information_barriers:read:admin` and `information_barriers:read:master`.